Downtime whose reason is coded `Other` or blank is measured on the claude-for-manufacturing pulse day record in `uncoded_share`:

```yaml
uncoded_share: { events: 0, minutes: 0, of_events: 2, of_minutes: 95 }
```

The breakdown of a day's downtime by cause, and the day's total minutes, include only ranked records. If the downtime export is missing, both are null. The total is `downtime_minutes_total`, and the breakdown is `downtime_by_reason`, where every entry gives a `reason_code`, its `minutes` and its count of `events`.